To have an editor validate an MCPB manifest, add the line below, which points at the v0.4 schema:

```json
"$schema": "https://raw.githubusercontent.com/anthropics/mcpb/main/schemas/mcpb-manifest-v0.4.schema.json"
```

The check matters because a manifest for an MCPB bundle (a local stdio MCP server packaged with its runtime) cannot carry extra keys. A field such as `entry` or `minHostVersion`, neither of which exists in v0.4, is an unknown key, and unknown keys are refused. The schema setting behind this strictness is `additionalProperties: false`.